**Q: I want my Claude Code status bar to show cache hits separately from fresh input. The totals lump them together. Where's the breakdown?**

Read `context_window.current_usage` from the JSON that Claude Code passes to your status line script. It splits the same token counts into four categories:

* `input_tokens`: input tokens in the current context
* `output_tokens`: output tokens generated
* `cache_creation_input_tokens`: tokens written to the cache
* `cache_read_input_tokens`: tokens read from the cache

The combined totals, `total_input_tokens` and `total_output_tokens`, can't tell cache reads apart from new input, so `current_usage` is the right choice for your case. It can be `null` before the first response or after `/compact`, so add a fallback:

```bash
jq -r '.context_window.current_usage.cache_read_input_tokens // 0'
```